**What workspace geo does a Managed Agents session get on Claude Platform on AWS, and can I change it?**

It gets `"us"`, and there is no setting to change it. Workspace geo determines where data is stored at rest and where endpoint processing such as image transcoding and code execution takes place. On Claude Platform on AWS it is not configurable, whether you use the Messages API or Claude Managed Agents, and Managed Agents sessions on that platform run with workspace geo `"us"`. That value is currently the only workspace geo available.

Inference geo is an independent setting. Choosing where model inference runs with `inference_geo` remains available on Claude Platform on AWS for supported models.